Bedtime stories from a children's app used to repeat themselves, so long ago its developer tuned the randomness settings and stored custom `temperature` and `top_p` values in a config file. Now he is preparing a branch that switches the model to `claude-opus-4-8` and wonders whether those tuned values can come along.

They cannot. At its launch on May 28, 2026, Claude Opus 4.8 returned a 400 error when any of the sampling parameters `temperature`, `top_p`, or `top_k` was set to a non-default value. One custom value among the three was enough to fail the request.

The fix is to leave all three parameters at their defaults, so the config entries come out of the branch. Falling back to Claude Opus 4.7 would not have rescued them, because that model rejected non-default sampling values the same way.